The log-rank test is the method named for trials whose primary endpoint is the time until an event, such as survival or time to progression. Alongside it, the protocol reports median times for the control and treatment groups, derives the hazard ratio from those two medians, and states how long accrual and follow-up last and how many events are required. These items make up the time-to-event part of Section 9.2 in the clinical-trial-protocol skill from anthropics/healthcare.